Lucia directs sales operations at a company that has trained everyone in one fixed way of qualifying deals. She doubts that a general chat model could run practice that follows her team's method.

At Yoodli, the model is one layer of the product. Anthropic's case study says Yoodli's engineering team built four things on top of Claude's conversational foundation: persona design, evaluation rubrics, conversation memory, and integrations with customer-specific sales methodologies. The examples given are Sandler and MEDDIC, structured frameworks that define how reps qualify and advance deals.

CTO Derek Sessions described the division of labor: "Claude provides the core conversational intelligence, and our engineering work shapes it into a structured, realistic practice experience." The methodology integrations are the part of Yoodli's own engineering that addresses Lucia's concern.